During a code review, a security-minded team lead asks a junior colleague a question about their Zoom event receiver: "If someone captured a genuine message and sent it to us again next week, would we accept it?" The handler currently checks only that the signature matches, so the colleague suspects it would.

Resending a captured valid request is a replay, and the webhooks troubleshooting guide in the partner-built Zoom plugin (Anthropic's knowledge-work-plugins repository) addresses it directly. A Zoom webhook handler should validate two headers:

```
x-zm-signature
x-zm-request-timestamp
```

It should also reject requests whose timestamp is stale, which the guide labels replay protection. The colleague therefore adds a step: besides verifying `x-zm-signature`, the handler reads `x-zm-request-timestamp` and refuses the request when that time is too old, so the week-old copy gets turned away.